Without a connected ERP or data warehouse, a user can still supply the numbers for an income statement by pasting a trial balance, uploading a spreadsheet or handing over income statement data. Claude is instructed to mention these options along with connecting a system, and to request three inputs: this period's revenue and expenses (by account or category), comparison figures from the prior period, prior year and/or budget, and known adjustments or reclassifications. This procedure is set by the `financial-statements` skill in the finance plugin of Anthropic's `knowledge-work-plugins` repository.